While sketching a knowledge base for his school district, Daniel, an instructional designer who also does the front-end work, realizes he has to decide what form the editing area should take before he can build the page around it. He has picked CKEditor 5, a rich-text editor, but does not know which variants it offers.

Selecting an editor type is one of the steps handled by the CKEditor plugin for Claude, listed in the Claude plugin marketplace on claude.com. The plugin helps choose among five CKEditor 5 editor types: Classic, Decoupled, Inline, Balloon and multi-root. That choice is part of the setup workflow the plugin covers, alongside picking an install method (npm, CDN or ZIP) and configuring plugins and toolbar items. Daniel can describe his page to Claude and ask for help setting up CKEditor 5, and the plugin guides the selection of an editor type.